**Worked example: when the Compliance API can't be disabled**

Suppose an administrator wants to disable the Compliance API for an organization, and the organization has a feature that requires it. These are the parts of the Claude API's Compliance Settings that bear on the case.

*The update operation.* Changes to an organization's Compliance Settings go through Update Compliance Settings, a POST request to `/v1/organizations/compliance_settings`. A GET request to that same path retrieves the settings.

*The parameter type.* `ComplianceSettingsStateParam` takes one of two forms. `ComplianceSettingsStateEnabledParam` is an object with `type: "enabled"`, and `ComplianceSettingsStateDisabledParam` is an object with `type: "disabled"`. The disabled form looks like this:

```json
{"type": "disabled"}
```

*The error.* The situation in this example is the one described by `compliance_api_in_use`, an error with HTTP status 400. Its meaning is that disabling the Compliance API isn't possible because one of the organization's features requires it.

*The details.* The error has a `details` field of type `ComplianceAPIInUseErrorDetails`. That object contains `error_code` set to `"compliance_api_in_use"`, the same string as the error's own code.

*What the administrator does next.* Reading the error message reveals which feature needs the Compliance API. If the administrator wants help, Anthropic's documentation says to contact Anthropic support.